**Need a real ceiling on cost and latency for my Claude agent. Is a task budget enough?**

Not by itself. A task budget (beta, Messages API) is only an advisory token target for the agentic loop. The enforced output limit remains `max_tokens`: once it is reached, the response is truncated with `stop_reason: "max_tokens"`. Set both, so that Claude paces against `task_budget` while `max_tokens` acts as the absolute ceiling against runaway generation. A Python example with Claude Opus 5.6:

```python
client = anthropic.Anthropic()

with client.beta.messages.stream(
    model="claude-opus-5-6",
    max_tokens=128000,
    output_config={
        "effort": "high",
        "task_budget": {"type": "tokens", "total": 64000},
    },
    messages=[
        {"role": "user", "content": "Review the codebase and propose a refactor plan."}
    ],
    betas=["task-budgets-2026-03-13"],
) as stream:
    response = stream.get_final_message()
```

Pick a reasonable `max_tokens`, remembering that it caps each individual request.